qpdf's `--rotate` and `--decrypt` options both appear in the research-agent `pdf` skill of anthropics/claude-agent-sdk-demos. With `--rotate=+90:1`, page 1 of the input is rotated by 90 degrees in the output file. With `--decrypt`, the password is removed from an encrypted PDF, and the example supplies that password through `--password=mypassword`.

```bash
# Rotate pages
qpdf input.pdf output.pdf --rotate=+90:1  # Rotate page 1 by 90 degrees

# Remove password
qpdf --password=mypassword --decrypt encrypted.pdf decrypted.pdf
```